Less re-explaining and more picking up where a user left off is the benefit Anthropic claims for a two-way flow of remembered context, announced August 25, 2026. Context built across months of chats, such as Q3 priorities and project status, is present the moment a task is handed over to run in the cloud. Details that surface during that task then return to chat. The product on the other side of this exchange is Claude Cowork, which uses the same memory as Claude chat.